Marisa, a backend developer at a consulting firm, wants Claude to find employees who overspent on travel by querying an expense service. Before optimizing anything, she needs a plain version to compare against.

Traditional tool calling with the Claude API fits: Claude requests a tool, her code runs it, and the output goes back to the model. The Claude Cookbook tutorial on programmatic tool calling, published November 24, 2025, wrote this baseline in Python as `run_agent_without_ptc(user_message)`. The function appends the user's message to a `messages` list, calls the API inside `while True`, and branches on `response.stop_reason`. In outline, with the branch bodies reduced to comments:

```python
def run_agent_without_ptc(user_message):
    messages.append({"role": "user", "content": user_message})
    while True:
        response = client.beta.messages.create(
            model="claude-sonnet-4-6",
            max_tokens=4000,
            tools=tools,
            messages=messages,
            betas=["advanced-tool-use-2025-11-20"],
        )
        if response.stop_reason == "end_turn":
            ...  # return the first text block
        if response.stop_reason == "tool_use":
            ...  # run the tools, append the results
        else:
            ...  # unexpected stop reason: print it and return
```